**Who actually counts as eligible when we offer ZDR on Claude?**

*Chatty version: we've got a real mix of customers, each has a user profile, and a couple of them build their own Claude-powered products on top of ours. Is it everybody?*

No, eligibility is narrower than that. On the Claude models your terms cover, zero data retention (ZDR) can go only to eligible business customers, and not every end customer qualifies. A user profile, which you use to attribute requests to a customer, doesn't confer eligibility. For the customers who serve Claude to their own customers, only their internal use can get ZDR. Requests from end customers who aren't eligible stay on standard data retention.